Live yield curves for DCF (discounted cash flow) models, real-time news for morning notes, current cross-asset pricing for portfolio rebalancing and actual financing economics for deal analysis can all be reached inside Claude through one partner-built plugin. Access has a condition: the user must hold active LSEG data entitlements. Announced among Anthropic's Cowork updates for finance, this route to LSEG's market data and analytics is the LSEG plugin.